To give teammates a Claude Code procedure that applies to one codebase, such as how to deploy it, write the steps in a `SKILL.md` file and commit it to the repository as `.claude/skills/deploy/SKILL.md`, following the pattern `.claude/skills/<skill-name>/SKILL.md`. Sessions running in that repository load it, and colleagues get it too once it has been committed. This location is known as the project location, and what you have made is a project skill.